People arrive in a Claude for Government tenant in one of two ways: by signing in, or by being pushed from the agency's directory over SCIM. Each path has its own list of rules for choosing the person's organization. The list evaluated at each sign-in holds the sign-in rules. The list evaluated when the directory creates or updates a user holds the provisioning rules, and an edit to that list applies once saved, with no further directory sync needed.